**Can I add a `working_dir` parameter to Claude's built-in bash tool?**

*I want Claude to pass a directory along with each command, so I planned to extend the input schema in my Claude API request.*

You can't extend it. The bash tool and the text editor tool are Anthropic-defined, schema-less tools: their input schema is built into the model and cannot be modified. A declaration consists of a `type` and a `name`, and you must not pass an `input_schema` for either one:

```json
[
  {"type": "bash_20250124", "name": "bash"},
  {"type": "text_editor_20250728", "name": "str_replace_based_edit_tool"}
]
```

This differs from user-defined tools, the ones you design yourself, which require a name, a description and a JSON Schema for their inputs. For the bash tool, the input Claude sends is either `{"command": "<string>"}` or `{"restart": true}`.